The office manager of a veterinary practice has been asked by a receptionist to approve a spreadsheet add-on for Claude. Before saying yes, he wants to know whether anyone has checked who actually built it.

The add-on is Google Sheets Skills - Automations.app, a plugin in the Claude marketplace, and its listing answers his question under the heading "Developer tier". The tier shown there is Verified. The listing explains the label: "Verified plugins come from developers whose identity Anthropic has verified." Beside the tier, the "Made by" line names Automations.app as the developer. So the manager can tell the receptionist that the plugin comes from Automations.app and that Anthropic has verified that developer's identity, which is what the Verified tier refers to.